**Users think my Claude Fable 5.1 agent has frozen**

*Hi, newbie here. My data-migration agent on Claude Fable 5.1 works through dozens of tool calls, and the chat shows almost no text meanwhile. People keep refreshing the page. What should I change?*

What you're seeing is a known tendency: Claude Fable 5.1 writes few progress updates during long tool-calling turns. Fix it in the prompt, in this order.

First, read through your instructions for anything that discourages updates, such as a line telling the model to stay quiet until it finishes, and delete it. Second, add an explicit request for updates:

```text
While you work, post short progress updates so the user knows which step you're on.
```

Do both steps. The Claude Fable 5.1 guide covers this under "Ask for user-facing progress updates."